To make the live preview in an interactive HTML design explorer reflect the chosen values, the state values are applied directly to the preview element's inline styles. The element with the id `preview` is looked up, and then its radius and padding are assigned in pixels:

```javascript
const el = document.getElementById('preview');
el.style.borderRadius = state.radius + 'px';
el.style.padding = state.padding + 'px';
```

These lines open the `renderPreview()` function shown in the design-playground template, which belongs to the playground skill of the Playground plugin in the anthropics/claude-plugins-official repository.